**Giving an agent what the company already knows**

A furniture retailer has years of customer profiles listing room sizes and favorite finishes. Dana, who maintains the company's backend, wants the new assistant to start with those facts. She also wants to see what it records later, and the marketing team wants a copy in its own database.

A memory store in Claude Managed Agents covers all three needs. The store is a container of text files that Claude reads and writes during a session under `/mnt/memory/{store-name}`. Dana's application has full read and write access to the same files through the REST API.

With that access she can seed a store with known facts before the first visit, audit what the agent has written afterward, and export everything to the company's own systems. Memory stores belong to the Claude Managed Agents public beta, and the API may change before general availability.